Say a script builds its Claude API request body by joining strings and leaves off a closing brace. The JSON is malformed and the call is rejected. The same rejection follows if the script puts a string where an integer is expected, or sends `messages` with no entries. In each case the response is a 400 `invalid_request_error`, which is not retryable.